Out of habit, the maintainer of a recipe-planning app ticks her own IAM role on every AWS permissions screen. She is now creating an encryption key for her workspace on Claude Platform on AWS, and she has already written a key policy granting access to `aws-external-anthropic.amazonaws.com`.

For customer-managed encryption keys (CMEK), the habit doesn't apply. In the AWS KMS console wizard, reached through **Customer managed keys** and **Create key**, she selects no key administrators, since her policy already gives the AWS account full admin control. She also selects no key users and adds nothing under **Other AWS accounts**, because the policy already grants the needed access. At **Edit key policy** she clicks **Edit** and replaces the whole policy with her own instead of merging the two. She then clicks **Next**, reviews, and clicks **Finish**.